**The last stage of a turn: `session.status_idle`**

`session.status_idle` comes at the end of the work that a user event sets off in Claude Managed Agents (beta). Before the agent emits it, the platform has provisioned the sandbox, run the agent loop and the tools, and streamed updates to the application. The event tells the application that the agent has nothing more to do. In this Python SDK loop, `client` is an `Anthropic()` client and `session` is an existing session:

```python
with client.beta.sessions.events.stream(session.id) as stream:
    # send the user.message event here, after the stream opens
    for event in stream:
        match event.type:
            case "session.status_idle":
                print("\n\nAgent finished.")
                break
```